A test engineer worries that her suite checks each helper agent alone but misses the cases where one hands off to another. The recorded support-desk run in Anthropic's `anthropics/single-agent-loop-kit` repository had this gap, and its README admits it.

The example's synthetic production traces, in `traces/traces.jsonl`, include a chain (a sequence of subagent calls) of `account` then `returns`. The eval used in the 2026-10-08 run had no task for that chain, so the run did not cover it. The kit did not check for such gaps when the run was made. It does now, with `chain_coverage.py`. Task t13 was added afterwards for the `account` then `returns` chain, along with six more tasks that watch for other breaks. Together these are t13 to t19, tagged `break-check`. For her concern, `chain_coverage.py` is the part of the kit that checks whether chains seen in traces have eval tasks.